New disease genes are published every week, yet a genetic test that was inconclusive the first time may wait many years for reanalysis. The explanation for a child's condition might therefore have been available for a couple of years without anyone having the time or capacity to look. AI tools meant to return answers ideally in hours, instead of weeks or years, were being built by the team of Professor Daniel MacArthur at the Centre for Population Genomics, as he said in Anthropic's customer Q&A on the Garvan Institute.